A Claude Fable 5 orchestrator, delegating work to one Claude Sonnet 5 worker on the Claude Platform, cut tail costs on 10 routine problems from BrowseComp, a benchmark for browsing agents. At the 90th percentile it cost $12 USD per run, compared with $33 USD for Claude Fable 5 alone. Its most expensive run cost $42 USD, compared with $84 USD solo, and that $84 USD run was also wrong. Anthropic's delegated figures carry a measurement band of about 20%.